Nadia runs events for a mid-sized publisher. To prepare a briefing, she digs through an Outlook thread, two Teams conversations, and a SharePoint folder, then pastes the pieces into Claude by hand. The Microsoft 365 connector replaces that copying. A connector links an outside service to a person's Claude account, and this one lets Nadia search across SharePoint, OneDrive, Outlook, and Teams from Claude.

Her plan is not an obstacle, since the Microsoft 365 connector is available on every Claude plan: Free, Pro, Max, Ultra, Team, and Enterprise. Because she uses a work account, admin setup has to come first. A Microsoft Entra Global Administrator grants a one-time consent for the company's tenant, and on Team and Enterprise plans a Claude organization owner also enables the connector. Once that is done, Nadia connects Microsoft 365 to her own Claude account.